Parallel tool use lets Claude return several tool calls in one response. On Amazon Bedrock, Amazon Bedrock (bedrock-runtime), Claude Models on Google Cloud (Google managed), and Microsoft Foundry, the feature is provided through the Messages API. Its status on these four platforms is available, and it covers all models.